**The `handler` function of an action template**

`handler` is the async function that executes an action in Anthropic's Email Agent Demo. It receives `params` and an `ActionContext` and resolves to an `ActionResult`. The `action-creator` skill's pattern wraps the work in try-catch. Success calls `context.notify` and returns `success: true` with a `message`, plus optional `data` and `refreshInbox: true`. Failure logs the error and returns `success: false`.

```typescript
export async function handler(
  params: Record<string, any>,
  context: ActionContext
): Promise<ActionResult> {
  try {
    context.notify("Action completed successfully", {
      type: "success",
      priority: "normal"
    });
    return {
      success: true,
      message: "Action completed successfully",
      data: { /* optional structured data */ },
      refreshInbox: true
    };
  } catch (error: any) {
    context.log(`Action failed: ${error}`, "error");
    return { success: false, message: `Failed: ${error.message}` };
  }
}
```